**Angle bracket escaping in a few lines of Python**

Angle bracket escaping replaces `<` with `&lt;` and `>` with `&gt;` in third-party text before the text goes into a tool result. It's a practice for async tools on the Claude Messages API that lowers the prompt injection risk without removing it.

```python
def escape_brackets(text: str) -> str:
    return text.replace("<", "&lt;").replace(">", "&gt;")
```

Skip the step for text that Claude must see exactly, such as source code that it edits.